Files with the `.go` extension get language server support in Claude Code automatically once the right plugin is installed. The server that activates for those files is gopls, the official one for Go, and the plugin whose installation enables this behavior is Go LSP (gopls) from the Claude plugin marketplace.